**The MCP pagination cursor**

A cursor, in Model Context Protocol (MCP) pagination, is an opaque string token that stands for a position in a result set. "Opaque" means that the client does not interpret its contents. The 2026-07-28 specification bases pagination on these cursors instead of numbered pages, so a client continues a list by sending a token such as `"eyJwYWdlIjogM30="` and not by naming a page number.